**Design note: building a Claude artifact that uses connected apps**

An artifact on a Claude Team or Enterprise plan can read from and write to a user's connected apps. Four rules shape how such an artifact behaves once it is shared.

**The capability is one organization-wide switch.** An admin turns on Enable artifact connectors under Visuals in Organization settings > Capabilities. It is either on or off for everyone. Admins have no way to limit which apps artifacts can reach.

**Connections belong to the person using the artifact.** Sharing an artifact does not share the author's connections, because each user connects their own apps. Plan for a colleague who opens the artifact to need a connection of their own. The single exception is a dashboard shared with live sharing, which displays results from the connection of the editor who shared it.

**Using connected apps does not confine the artifact to the organization.** Artifacts that use connected apps or ask Claude questions can leave when the organization's External sharing or Email invitations outside your organization settings allow it. The artifacts that can't leave, even with both settings on, are those that connect to other websites and those with an uploaded file that is still being checked or didn't pass the check.

**A link delivers less to outsiders.** When someone opens the link from outside the organization, or without signing in, connected apps and Claude features don't work for them. An artifact whose value depends on live reads from a connected app is therefore a poor fit for a public link.